A customer-support widget for a furniture shop displays whatever text the Claude API returns. After the developer adds a background call that condenses old turns, the handler looks for a chat reply in that response and finds none.

This is the expected result of on-demand compaction (beta `compact-2026-09-04`), requested with `"compaction": {"type": "summarize"}`. A successful response holds one signed `compaction` block, which carries the summary, and nothing else. Its `stop_reason` is `"compaction"`.

The widget therefore handles this call apart from customer replies. It checks for `stop_reason: "compaction"` and stores the block. On the first request after the block arrives, it drops exactly the summarized messages from the front of the history and puts the block first, as an `assistant` message of its own. Answers to the customer continue to come from ordinary turns.